**`oidc.google_groups` in Claude apps gateway**

`oidc.google_groups` is a `gateway.yaml` setting that finds each user's groups by querying the Admin SDK Directory API, using a service account that has domain-wide delegation. Claude apps gateway needs it for group-based rules in `managed.policies` when Google Workspace is the identity provider, because the id_tokens Google issues include no `groups` claim. If you leave `oidc.google_groups` unconfigured, write your policies to match on `email_domain`.